The server in Anthropic's copilot-kit-ag-ui quickstart has to know which Managed Agents environment, agent and agent version to use. Its first choice is the lockfile `claude-lock.json`, and without it the values come from `ANTHROPIC_ENVIRONMENT_ID`, `ANTHROPIC_AGENT_ID` and `ANTHROPIC_AGENT_VERSION`. The resources themselves are described in files for `ant apply`: the container in `environments/financial-assistant.yaml`, and the agent in `agents/financial-assistant.md`, whose prose serves as the system prompt and whose frontmatter holds the configuration. The lookup is done in `server/src/resources.ts` by `loadAgentIds()`.